**How to pay and manage invoices on a sales-assisted Claude Enterprise plan**

A sales-assisted Claude Enterprise plan has no credit balance to run down. Each member's usage is metered and added to one monthly invoice, which shows the organization's usage for that billing period. A heavy user never blocks a colleague by consuming a lot, but the bill grows, so set spend limits if you want a ceiling.

1. **Check the invoice amount before choosing a payment method.** Invoices arrive by email with a secure payment link. You can pay by bank transfer (ACH or wire) or by credit card. An invoice of $50,000 or more can be paid only by bank transfer, and the payment page hides the credit card option at or above that amount.

2. **Ask your account manager if you want automatic card payment.** Sales-assisted invoices aren't charged to a saved card unless you arrange it. Contact your Anthropic account manager, who sets it up with the billing team. The payment method settings in Organization settings > Billing apply only to self-serve Enterprise plans, so they can't enable it. Plan for the change in timing: with automatic payment, the card is charged on the invoice date rather than at the end of your payment term.

3. **Keep the purchase order (PO) number and invoice recipients current.** Both are edited in Organization settings > Billing by an Owner, a Primary Owner, or a custom role with the Billing permission set to "Can manage". An edit affects only invoices issued after it. If the fields are read-only for you, ask an owner or your account manager to make the change. Plans billed through AWS Marketplace don't have these settings.